Claude Science is an Anthropic application, currently in beta, meant for every digital step of life science. In the Claude Science product guide, Anthropic describes the application as its answer to what it calls the "toil tax" on every experiment. The scope that Anthropic claims for the product is broad: it covers each step of life science work that is done digitally rather than one stage of an experiment.